**Q: I just changed `continuousAccessEvaluation` on our local Microsoft 365 connector entry in Claude Desktop on 3P. When does it kick in, and will users notice?**

The new value covers Microsoft Graph tokens issued after the connector next starts, and what users see depends on their app version.

On Claude Desktop 4.29.0 and later, users sign in again. Before 4.29.0, there is no new sign-in, and a token that was already issued stays in use until it expires. A user on one of those older versions who wants to sign in again right away can select **Disconnect** and then **Connect**.

Versions earlier than 1.49585.0 ignore the field altogether and request standard one-hour tokens.